**Q: I've got a mockup and nobody around to look at it before my review tomorrow. Is there anything in Claude's Design plugin for that, and what would I even ask?**

Design critique is one of the uses named on the Design plugin's Claude Marketplace listing. The example prompt given there is:

"Review this mockup for usability issues and consistency with our design system"

That wording asks for two things in a single request. One is a check for usability issues in the mockup, and the other is a comparison of the mockup against your team's design system to see whether it is consistent.